`cma-server.example.yaml` carries annotations for the common setting keys of a self-hosted Claude Managed Agents server. Its location is the top level of the release archive. It covers the common keys, so it is not a promise of a complete list. When Anthropic's pages for the self-hosted product show a setting and your server rejects that setting, the remedy is to upgrade the server.